**Adding web fetching to a beta Messages request**

Fetching web content in a Claude API beta Messages request can be shaped by several optional settings. Domains are controlled with `allowed_domains` and `blocked_domains`, amounts with `max_content_tokens` and `max_uses`, and fetchable URLs with `url_sources`. The remaining options are `allowed_callers`, `cache_control`, `citations`, `defer_loading` and `strict`. All of these belong to the tool with `type` set to `web_fetch_20250910` and `name` set to `web_fetch`, the only two fields that are not optional.

```json
{"type": "web_fetch_20250910", "name": "web_fetch", "max_uses": 3}
```